**What the Cowork Memory plugin includes**

Cowork Memory, a plugin in the Claude marketplace for persistent memory across Cowork sessions, includes seven skills and one hook. The skills are `cowork-mem`, `do`, `knowledge-agent`, `make-plan`, `mem-search`, `smart-explore` and `timeline-report`. The hook is `PostToolUse`, and it runs after a tool call.